**`GET /v1/compliance/activities`**

`GET /v1/compliance/activities` is an endpoint of Anthropic's Compliance API, documented under the title "Query compliance activities". A call to it lists compliance activities for the authenticated tenant, so the results are scoped to the tenant that the request authenticates as. The HTTP method is GET, and the path sits under `/v1/compliance`.

```
GET /v1/compliance/activities
```